**Subtract or add: two ways to narrow the toolset**

*We run two agents on Claude Managed Agents (beta). One needs nearly everything, the other only reads and searches files. Same config style for both?*

Each suits a different style. For the first, leave the defaults on and disable the unwanted tool in `configs`:

```json
{
  "type": "agent_toolset_20260401",
  "configs": [{ "name": "bash", "enabled": false }]
}
```

For the second, switch the baseline off with `default_config.enabled` set to `false`, then enable only what it needs:

```json
{
  "type": "agent_toolset_20260401",
  "default_config": { "enabled": false },
  "configs": [
    { "name": "read", "enabled": true },
    { "name": "grep", "enabled": true }
  ]
}
```

The second form works because `default_config` sets the baseline for every built-in tool, and per-tool `configs` entries override it.